Delivery cyclists glance at a route assistant between stops, and they complain about paragraphs of text. Hoping for terser answers, the developer dropped Claude Opus 5 from `high` effort to `low`, yet many replies are still long.

Effort is the wrong control for this. On Claude Opus 5, the effort parameter governs the volume of thinking, and changing it does not reliably shorten the visible response. Length should be requested in the prompt. In Python:

```python
response = client.messages.create(
    model="claude-opus-5",
    max_tokens=4096,
    messages=[{
        "role": "user",
        "content": "Bridge Street is closed. Suggest a detour in two sentences or fewer.",
    }],
    output_config={"effort": "low"},
)
```

The `low` setting can still stay for its token cost and response time, provided evals show that quality holds. The words "two sentences or fewer" are what ask for brevity.